Claude Cowork covers three stages of hiring and onboarding in Claude Academy's nonprofit hiring tutorial. Before the hire, Claude builds the hiring packet, meaning the job post, interview guide and screening rubric. After the hire, it plans the first 90 days, beginning with pre-day-one paperwork and setup. Finally, it answers the new associate's question about a donor's gift card from the handbook.